Best-of-N verification is an advanced technique for spotting Claude's hallucinations, meaning text that is factually incorrect or inconsistent with the given context. The developer runs Claude through the same prompt multiple times and compares the outputs. Inconsistencies among them could indicate hallucinations, which makes the points of disagreement the places to examine.